### Searching the web from a Bedrock-hosted agent

**Asked:** Surely `{ "name": "web_search", "enabled": true }` in the toolset config gives my agent search on Amazon Bedrock, same as on the Claude API?

**Answered:** It doesn't. Claude Managed Agents is available in beta on Amazon Bedrock, but the two built-in web tools are not offered there: neither `web_search` nor `web_fetch`. This is a platform limit, so enabling the tool in the `configs` array of `agent_toolset_20260401` isn't the fix.

For search there is an AWS route. An agent on Amazon Bedrock can use AWS's Web Search Tool, reached through Amazon Bedrock AgentCore Gateway. That alternative is for web search; the built-in `web_fetch` tool, which fetches content from a URL, remains unavailable on Bedrock.